**Q: Am I right that KPMG uses Claude Mythos for security work, specifically finding vulnerabilities?**

You are, as of November 2026. In an interview Anthropic published on November 23, 2026, Todd Lohr, KPMG US Vice Chair and Head of Client Technology & Innovation, said: "we're using Claude Mythos to identify system vulnerabilities, and cyber AI more broadly to defend against them." His description has two parts: Claude Mythos for finding the weaknesses, and AI for cybersecurity in general for the defense. Lohr also said this was an area where KPMG was investing heavily alongside partners like Anthropic.